While writing the HTML for a help-desk page, a front-end contractor reaches the embedded frame that will hold Zoom's agent portal and wonders which browser permissions to grant it. The zoom-cobrowse-sdk skill, part of the partner-built Zoom plugin in anthropics/knowledge-work-plugins, gives an example agent iframe for the Zoom Cobrowse SDK, Zoom's toolkit for collaborative browsing. Its `allow` attribute lists five permissions: autoplay, camera, microphone, display-capture and geolocation, each followed by `*`.

```html
<iframe 
  id="agent-iframe"
  width="1024" 
  height="768"
  allow="autoplay *; camera *; microphone *; display-capture *; geolocation *;"
></iframe>
```

In the skill's example the frame starts with no `src`. A script fetches an agent token from the developer's server and then sets the address to the Zoom agent portal, so the contractor can copy the markup above and fill in `src` at runtime.